**Q:** Before I ask our owner to disable Claude Tag by default, what gets switched off? I believe channels where people already talk to Claude are grandfathered in.

**A:** They aren't grandfathered. The procedure for turning Claude Tag off by default turns Claude off in Slack channels that are in use. Turn Claude on in your approved channels beforehand by setting each one up with `enabled` set to `true` through the Claude Tag API (beta, Claude Enterprise organizations only).

Expect two more effects. Claude is also turned off in group direct messages. And if you run a Slack Enterprise Grid, the procedure might turn Claude off in an approved channel that's shared across the Grid. One-to-one direct messages aren't covered by it.